**Q: We buy Claude through Microsoft Foundry, and I've always sent every data question to our Microsoft seller. Can they handle all of it?**

They can take some of it. Two kinds of request can go to either your Microsoft seller or your Anthropic account team:

- Questions about an Azure subscription's retention settings
- Requests for legacy zero data retention (Legacy ZDR)

Two others go to your Anthropic account team:

- Requesting the HIPAA configuration for an Azure subscription
- Asking whether you qualify to use Covered Models with zero data retention

Covered Models are the models that require 30-day data retention unless you qualify for zero retention. Ask the Anthropic team about them even if Legacy ZDR is already enabled on your subscription.